Recurring charges are the subject of four tools that Claude can reach in a user's personal finance data. Payments appear in the name `get-recurring-payments`, key metrics in `get-recurring-key-metrics` and `get-recurring-aggregated-key-metrics`, and the recurring items themselves in `get-recurrings`. The four come with the connector for Copilot Money, a personal finance app in the Claude marketplace, and that connector is currently read-only.